The breakdown-diagnosis skill in Claude for Manufacturing sets a search order and a weighting rule for close-out notes, the prose technicians write when they close maintenance work orders. Claude is told to search the failed asset first and then its siblings of the same model, because a new machine or one with thin history is not a dead end. Matching notes are weighted by symptom similarity and only then by recency. Under that rule, a note from two years ago describing this exact symptom outranks a generic note written last month.